# Troubleshooting: Claude Code no longer follows something you told it

**Symptom.** You gave Claude an instruction, such as a naming convention, and later work in Claude Code ignores it. There are two common causes.

## Cause 1: you are in a new session

Sessions in Claude Code are independent. A new one begins with a fresh context window and carries none of the conversation history from earlier sessions.

To get the old conversation back, resume it with `claude --continue` or `claude --resume`. The session reopens under the same session ID, and what you send next is appended to it.

If the instruction should apply every time, write it in CLAUDE.md, the markdown file that holds your persistent project instructions. Claude can also carry learnings from one session to the next through auto memory, the learnings it saves automatically as you work.

## Cause 2: the conversation was compacted

When a long session approaches the auto-compact window, Claude Code automatically compacts the conversation into a summary. Your requests and key code snippets are kept, but detailed instructions from early in the conversation may be lost.

Move lasting rules into CLAUDE.md. You can also control what compaction preserves in two ways:

1. Add a section named "Compact Instructions" to CLAUDE.md.
2. Run `/compact` yourself and give it a focus:

```text
/compact focus on the API changes
```

## Telling the causes apart

If the instruction was given in a previous session, look at cause 1. If it was given near the start of the same long session, compaction is the likelier explanation.